Re-processing recordings that Zoom manages, so that the transcripts follow one's own settings, takes two stages. First the recordings have to be fetched or downloaded; afterwards the exported media has to be transcribed. In the partner-built Zoom plugin for Claude, the first stage belongs to the `zoom-rest-api` skill and the second to the `scribe` skill, which describes this pairing under the scenario name "Zoom Recording Export + Re-Transcription."